Five rounds of excellent changes to a Claude-powered app can end with no provable gain when measurement noise outweighs the gain being sought. `/claude-api hillclimb`, the workflow for improving an app against a fixed eval, raises this at the outset and offers three remedies first: repeat each case more times, enlarge the case set, or use a metric with finer granularity. The warning sign is a paired-difference confidence-interval half-width bigger than either the distance from baseline to ceiling (headroom) or the smallest improvement worth acting on. That half-width is the eval's noise floor.